**We already have our own AI agent outside ClickHouse. Can it reach our ClickHouse Cloud data, or is that reserved for the built-in agents?**

It isn't reserved for them. ClickHouse Cloud includes ClickHouse Agents, the Claude-powered agents that you can build without code and share with a team, but those are not the only agents with a path to the data. Other AI agents can query the same data through ClickHouse's MCP server, a server that exposes the data to agents over the MCP protocol. The built-in agents and outside agents therefore work against the same ClickHouse Cloud data, with the outside ones connecting by way of that MCP server.